**We run a fleet of Claude Code machines that get keys from an `apiKeyHelper` script. Can I restrict their models from the admin console?**

Use MDM or managed settings files for that fleet. Settings delivered from the admin console, called server-managed settings, have to be fetched by the session using an eligible login to your organization or an OAuth token issued for that organization. Machines that authenticate with API keys should receive the `availableModels` model allowlist through device management or a managed file instead. This holds whether the key is configured directly or generated by an `apiKeyHelper` script.